A product analyst is designing a table that shows the company's Claude keys and needs to decide on columns: a label, who made each key, when, and what state it is in.

An example response from the Claude API's List API Keys endpoint (`GET /v1/organizations/api_keys`, in beta) shows these fields on each key object in `data`: `id`, `created_at`, `created_by` (an object with `id` and `type`), `expires_at`, `key_type`, `name`, `partial_key_hint`, `principal`, `scope`, `status` and `type`. An excerpt:

```json
{
  "id": "apikey_01BcDeFgHjKmNpQrStUvWxYz",
  "created_at": "2024-10-30T23:58:27.427722Z",
  "created_by": {"id": "user_01WxYzAbCdEfGhJkMnPqRsTu", "type": "user"},
  "key_type": "user",
  "name": "Developer Key",
  "status": "active",
  "type": "api_key"
}
```

For his table, `name`, `created_by`, `created_at` and `status` cover the four columns, and `expires_at` makes a natural fifth.